**How to set up and adjust the Commercial Legal plugin for Claude**

The Commercial Legal plugin, found in the Claude marketplace on claude.com, keeps a team practice profile: a written description of how a team handles commercial contracts. These steps cover creating the profile, changing it and organizing work afterward.

1. **Run cold-start-interview the first time you use the plugin.** It interviews you to learn your commercial contracts practice, then writes the team practice profile.

2. **Use customize for later changes.** When a single item needs updating, customize guides you through that one change, so the full cold-start interview does not have to be repeated. Risk posture, escalation contacts and playbook positions are among the things it can adjust.

3. **Know where escalations are decided.** When a contract issue needs approval, escalation-flagger finds the right approver by following the escalation matrix, which is kept in this file:

```
~/.claude/plugins/config/claude-for-legal/commercial-legal/CLAUDE.md
```

   Along with routing the issue, escalation-flagger drafts the ask, meaning the request that goes to that approver.

4. **Set up matter workspaces if you serve several clients.** The matter-workspace component is meant for multi-client practitioners. Its actions are new, list, switch, close and detach (practice-level). Reach for it to create a matter, to change which matter is active, to list matters or to archive one.